**Ten models apart: comparing the two Microsoft Foundry lists for on-demand compaction**

Seventeen and seven are the numbers to remember for on-demand compaction on Microsoft Foundry. The feature, in beta on the Messages API, has Claude return a summary of the conversation when a request includes the `compaction` parameter. Foundry hosted on Anthropic supports it on 17 models, and Foundry hosted on Azure supports it on 7.

| Family | Hosted on Azure | Listed only when hosted on Anthropic |
| --- | --- | --- |
| Claude Fable | none | 5.2, 5.1, 5 |
| Claude Mythos | none | 5.2, 5.1, 5 |
| Claude Opus | 5.5, 5, 4.8 | 5.6, 4.7, 4.6 |
| Claude Sonnet | 5.6, 5.5, 5 | 4.6 |
| Claude Haiku | 5.5 | none |

The middle column is the whole Azure-hosted list: Claude Opus 5.5, Claude Opus 5, Claude Opus 4.8, Claude Sonnet 5.6, Claude Sonnet 5.5, Claude Sonnet 5 and Claude Haiku 5.5. Each of these is on the Anthropic-hosted list too.

Six of the ten additional models come from two families that the Azure-hosted list omits entirely. A Foundry developer who wants to compact conversations on Claude Fable 5.2, 5.1 or 5, or on Claude Mythos 5.2, 5.1 or 5, finds them only under the offering hosted on Anthropic.

Three more are Claude Opus 4.7, Claude Opus 4.6 and Claude Sonnet 4.6. They support the feature on Anthropic-hosted Foundry and on Claude Models on Google Cloud (Anthropic managed and Google managed), yet they are not listed for Azure hosting. Claude Opus 4.8 is therefore the only version 4 model on the Azure-hosted list. The tenth model is Claude Opus 5.6.